**What a Claude apps gateway needs to know to federate with Anthropic**

To exchange a workload's OIDC JWT for a short-lived bearer through Workload Identity Federation, the Claude apps gateway needs the rule, the organization, and the token's file path. A rule spanning several workspaces also demands a `wrkspc_...` value in `workspace_id`. Checking the expected target is your choice, done by adding a `svac_...` value as `service_account_id`. The three base values go under `auth` on a `provider: anthropic` upstream as `federation_rule_id`, `organization_id`, and `identity_token_file`:

```yaml
auth:
  federation_rule_id: ${ANTHROPIC_FEDERATION_RULE_ID}
  organization_id: ${ANTHROPIC_ORGANIZATION_ID}
  identity_token_file: /var/run/secrets/anthropic/id-token
```